While debugging, a contractor named Hana noticed a long string of letters and digits at the bottom of a group-membership reply from the Claude API. She wondered whether it was an error code she could ignore.

It was the `next_page` field of the List RBAC Group Members response, which lists the members of an RBAC (role-based access control) Group. The field is a token, typed as a string or null, and it looks like this:

```json
"next_page": "eyJjdXJzb3IiOiAicmJhY19ncm91cF8wMSJ9"
```

To retrieve the next page of data, Hana supplies that token as the `page` query parameter on her following request to `/v1/organizations/rbac_groups/{rbac_group_id}/members`. The names differ on each side: the response says `next_page`, the request says `page`. Her code must also handle a null value. This is a beta organization endpoint, and the RBAC Groups API requires a Claude Enterprise organization.